Jamal works evening shifts at a restaurant while finishing an accounting degree, so he plans his week in one-hour blocks. His advisor suggested he build some AI skills before job hunting, and his first question was how much time it would cost.

The Claude Academy course AI Fluency for students takes about 3 hours in total. It contains 5 lessons and 1 quiz, so Jamal would need to set aside roughly three of his blocks. The content matches his advisor's suggestion: the course builds AI fluency skills for learning, career planning, and academic success through responsible AI collaboration, using the 4D framework of delegation, description, discernment, and diligence. It sits under "Start here" in the Claude for higher education collection and is the longest of the three courses listed there.